**We run a nightly Claude job. Could tonight's request reference last night's response ID, so cache diagnostics shows whether our prompt drifted?**

Don't rely on it. Cache diagnostics on the Messages API resolves `previous_message_id` by finding a stored fingerprint of the earlier request, and those fingerprints have limited retention: they expire after a short period. Once too much time has passed, the response carries `previous_message_not_found`, which means no comparison took place and says nothing about drift.

Run comparisons between closely spaced requests. To test your job's prompt construction, build and send the request twice in quick succession, include the `diagnostics` object on both, and pass the first response's `id` as `previous_message_id` on the second.